**Q: We're building a Zoom meeting bot that needs audio, video, transcripts and chat over RTMS. What permissions does the app have to request, and where are they set?**

Those permissions are OAuth scopes, and the RTMS webhooks reference in the partner-built Zoom plugin (anthropics/knowledge-work-plugins) lists four as required for meetings. In your Zoom Marketplace app, go to Features → Scopes → Add Scopes and search "rtms".

| Scope | Purpose |
|---|---|
| `meeting:read:meeting_audio` | Access meeting audio |
| `meeting:read:meeting_video` | Access meeting video |
| `meeting:read:meeting_transcript` | Access transcripts |
| `meeting:read:meeting_chat` | Access chat messages |

Meetings use a General App with OAuth credentials, so that is the app on which you add the four scopes.